**Case study: an internal assistant becomes a free public tool**

A software company built a release-notes summarizer on Claude Platform for its own engineers. In the Verification Portal (portal.anthropic.com) the organization was classed as **Internal use**, the label for an organization where only the company's team uses Claude, for example for coding help. The company had accepted the terms for Enterprise Frontier Safeguards (EFS), which is in beta.

Later the product team proposed publishing the summarizer on its website. It would cost nothing, and visitors would click a button with no way to write a prompt. The product manager assumed the label could stay. It could not: **Customer use** applies whenever people outside the business use the product or service, and neither a zero price nor the absence of a prompt box is an exception.

The admin then had three things to arrange.

1. **The switch itself.** Anthropic support handles some changes from Internal use to Customer use, and an organization whose company accepted the EFS terms is one such case. Organizations with Cyber Verification Program access or any form of zero data retention are others.
2. **Traffic separation.** The program requirements that the portal can ask a company to confirm differ by label. Internal use calls for separating traffic with workspaces within 2 weeks. Customer use calls for separating it with user profiles before customers are served. Phishing-resistant multi-factor authentication is listed for both.
3. **Approval and Access Transparency.** EFS is for internal use only unless Anthropic approves the company to offer it to customers. For a company that does offer it, different rules for Access Transparency, the record of Anthropic personnel access to covered data, apply only in the organization carrying the customers' traffic. The account team can say which organizations and workspaces have it.